**Can't I just hardcode `default` in Claude Managed Agents trace links? I assumed the Console would forward me to whichever workspace holds the session.**

It won't forward you. The Anthropic Console has no automatic redirect between workspaces, and it also offers no session route that leaves the workspace out. If the session lives in a non-default workspace, a link such as `https://platform.claude.com/workspaces/default/agents/sessions/{session_id}` opens a "Session not found" page.

That page has a **Search workspaces** button that will locate the session, but someone has to click it. To land directly on the trace, put the ID of the workspace that owns your API key where `default` stands. Hardcoding `default` works only when the key belongs to the organization's Default workspace.